A staff accountant at a landscaping company has two chores left on Friday: booking the payroll entry, and finding out why the cash balance in the books differs from the bank statement.

Anthropic's Finance & Accounting plugin for Cowork and Claude Code has a command for each. `/journal-entry` generates accruals, fixed asset entries, prepaids, payroll and revenue entries, with proper debits/credits and supporting detail, so payroll is among the entry types it covers. `/reconciliation` compares general ledger (GL) balances to subledger, bank or third-party balances and identifies reconciling items, the items that account for the difference. For the bank accounts in December 2024, the plugin's README gives this example:

```
/reconciliation cash 2024-12
```

Its README says qualified financial professionals should review all outputs before use in financial reporting.